To keep requests small, a meditation-journal companion sends the Claude API only the last twenty messages. With every new entry the oldest one falls off the front. The developer expected faster replies, yet usage data shows that history is hardly ever read from the prompt cache.

The sliding window explains it. Dropping the oldest message changes what was already sent, and client-side trimming on every turn restarts the cache on every turn. The request is shorter, but the history loses the cache reads that lower time to first token, which makes this a costly way to shrink a conversation for latency.

The better default is an append-only history. If it truly has to shrink, context editing or server-side compaction restarts the cache only when content is cleared or summarized.